File uploads in Zoom Events use three APIs: Upload events file, Upload events multipart files, and Initiate and complete the multipart file upload. Two classic OAuth scopes list this set in `classic-scopes.md`, a reference file of the Zoom plugin in the anthropics/knowledge-work-plugins repository. The account-level one is `zoom_events_file:write:admin`, and the plain one is `zoom_events_file:write`.